**Rewording a declined request on a stored conversation**

When the model declines a turn and you want to try different wording, adding the new version to the same Claude message thread (beta) is the wrong move: the declined exchange might be saved already and would remain in the history. Build a new thread from your own copy, with that turn rephrased or removed. Check first for a `compaction` block in the response, since that means a refused summary with nothing stored, and this procedure isn't the one to follow. The signal for all of this is `stop_reason: "refusal"`.